**Expired credit grants in Invoice history**

Invoice history, the Console list of Claude API invoices that Admin and Billing users can open, contains more than charges. Expired credit grants appear there too. Such an entry isn't a charge, even though it is shown in the same place as invoices, so it shouldn't be counted as money the organization was billed for Claude API usage.